**How do code and humans each get at a self-hosted Claude Managed Agents server?**

Code and people have separate routes. Your applications, meaning your own code and scripts, reach the server with the SDK or the `ant` CLI. These are the same tools that work with Anthropic's hosted service, since both expose the same API.

People can use the console on your server. It is a webpage served at the server's address, where users sign in through your identity provider and then create agents and run sessions. A script can therefore drive the server through the SDK or `ant`, while a teammate opens the server's address in a browser and starts a session from the console.